A consultancy serves three clients: one calls Anthropic directly, one goes through AWS, and one through Google Cloud. Ingrid, who maintains their shared library, has three copies of the code that looks up an agent thread and wants to know which parts she can merge.

For Get Session Thread, the beta Managed Agents endpoint that retrieves one execution thread of a session, two headers are identical across the examples for the Claude API, Claude Platform on AWS and Google Cloud (Anthropic managed):

```
anthropic-version: 2026-10-21
anthropic-beta: managed-agents-2026-04-01
```

Ingrid defines this pair once and reuses it for all three platforms. The host and the authentication still differ: a bearer API key for the Claude API, SigV4 signing for Claude Platform on AWS, and a `gcloud` access token for Google Cloud. Those parts stay in per-platform code.